An ID that your own server generates for each incoming HTTP attempt would give a retried request a different key from the original. That matters for Inference hooks (Claude Enterprise organizations only), because Anthropic retries once when its connection to your AI security server fails. For stored allow and deny verdicts, use the identifier Anthropic supplies, which is unique to the delivery and unchanged on that retry. Both attempts then map to the same record key. The value to use is the `webhook-id` request header.